**Q: `waitForRTMSWebhook()` times out. First things to check?**

That timeout is the symptom of the "Webhook Never Arrives" problem in the RTMS Bot guide of the partner-built Zoom plugin (knowledge-work-plugins repository). A Zoom RTMS (Real-Time Media Streams) bot waits here for the `meeting.rtms_started` webhook, which carries the signaling and media WebSocket URLs:

```javascript
const rtmsInfo = await waitForRTMSWebhook(MEETING_UUID);
```

Start with two checks. First, verify that the webhook endpoint is HTTPS and publicly accessible. Second, open Event Subscriptions in Zoom Marketplace and confirm that `meeting.rtms_started` is enabled. The guide notes that there is no polling fallback, so without this webhook RTMS is unavailable to the bot.